# Remote-managed settings with an invalid entry in Claude Code

Remote-managed settings, the policies delivered to Claude Code remotely, changed how they handled errors in version 2.1.169 (June 8, 2026). When the payload contained an invalid entry, Claude Code applied the policies that remained valid and surfaced the validation error. Before that release, the whole payload had been dropped silently.